An online tutoring company has three Claude organizations linked in Anthropic's Verification Portal: two on the Claude API and one on Microsoft Foundry. A developer who administers only one of the Claude API organizations volunteers to accept the data retention terms for all of them.

She doesn't yet have the standing to do it. Whoever accepts the Platform Zero Data Retention terms for linked organizations has to be an admin of each linked organization. Three platforms are exempt from that requirement: Claude Platform on AWS, Claude Models on Google Cloud (Anthropic managed), and Microsoft Foundry.

Here the person accepting needs admin rights in both Claude API organizations, and needs none in the Microsoft Foundry one. The acceptance itself happens once, under **Programs** in the Verification Portal, in an organization that is on the Claude API.